A moving company pays an outside service to tag incoming support email, and its developer has built a replacement on the Claude API in Python. The owner wants pass marks in writing before any test results arrive.

Two example thresholds give a starting point for evaluating a Claude ticket classifier:

- **Accuracy:** 95 percent, out of 100 tests.
- **Cost per classification:** a 50 percent reduction on average, across 100 tests, from the current routing method.

The cost target is relative, so the baseline here is what the outside service charges per email. Accuracy comes from comparing each predicted intent with the actual intent in the test case, and cost is calculated from the input and output tokens in `message.usage`:

```python
usage = message.usage
correct = actual_intent.strip() == intent.strip()
```

Both figures are examples, and the company may set thresholds that match its own requirements.